**Q: Why Claude, in Vambe's own words?**

Diego Chahuán, co-founder of the Chilean conversational AI startup Vambe, put it this way in the Claude Platform case study: "The main difference was function calling reliability." Function calling is what lets an AI agent execute actions instead of only responding to messages, and Vambe's platform has to carry out real business actions. Chahuán explained that when a model misunderstands a function call or executes it incorrectly, "it doesn't just break the conversation—it costs the customer money or damages their reputation." He added that "Claude got this right far more consistently than other models." The version he credited elsewhere in the case study with the function-calling breakthrough was Sonnet 3.5.